**MCP resource `size` field: is that tokens, or the length of the base64 string?**

Neither. In the Model Context Protocol (MCP) 2026-07-28 schema, `size` on a `Resource` is the size of the raw resource content in bytes. It is measured before base64 encoding and before any tokenization, so a server should report the byte count of the original content.

The field is an optional number, supplied if the size is known, and a server that doesn't know it can omit it. Hosts have two uses for the value: displaying file sizes to the user, and estimating how much of the context window the resource would take up.